`./scripts/mock` starts the mock server that most tests in anthropic-sdk-python, the repository of the Anthropic SDK for Python, require. The mock server is steady, found at github.com/dgellow/steady, and it is set up against the OpenAPI spec. With it in place, contributors run the tests through a second script, `./scripts/test`.

```sh
$ ./scripts/mock
```

```sh
$ ./scripts/test
```